**Q: I'm new to Anthropic's small-business plugin and found a file called `connector-call-shapes.md`. What is it for?**

It is a table shared across the whole plugin, stored at `small-business/shared/connector-call-shapes.md` in the GitHub repository anthropics/knowledge-work-plugins. Each row describes a call to a connector (an outside tool such as Gusto, HubSpot or Square) that fails when you pass parameters in the obvious shape and works when you pass them in the right one. The file states that none of these is a bug. They are shapes the connector requires and that the tool description does not make obvious. It tells Claude to read a connector's row before making the first call to that connector.